**Environment lifecycle in Claude Managed Agents**

The environment lifecycle in Claude Managed Agents has four operations: list, retrieve, archive and delete. An environment is the primitive that defines where sessions run. Archiving makes it read-only, and sessions that are already running in it continue. Deletion is stricter, since it succeeds only if no sessions reference the environment. Each environment's `name` must also be unique per organization and workspace.